Finance at a travel-itinerary company wants to budget around the saving that engineering measured after migrating Claude models, but the percentage came from the eval harness's own token ledger. A harness may count cache reads and writes differently from the Claude API, which bills cached tokens using exact token counts from the cache breakpoints, so the ledger's reduction can be larger than the billed one.

In one measured migration, the winner read -43% versus the old-model baseline on the harness ledger. Re-pricing both arms the way the API bills cached tokens shrank that to about -40%. The two arms compare like-for-like under either accounting, provided both use the same basis. Engineering should check how its ledger prices cache reads and writes before quoting absolute costs, re-price both arms together for finance, and label the basis. Ratios on one basis are more robust than absolutes.